**Two inputs, two jobs: content and shape in Claude structured outputs**

A service that hands Claude's answer straight back to its own callers needs that answer in a fixed JSON layout. On Claude Platform, the feature built for this is structured outputs: the request carries a JSON schema, and Claude's response follows it.

Such a request has two inputs that are easy to confuse. The user message says what the response is about. The schema says how the response is laid out. In the Anthropic Python SDK, the schema reaches `client.messages.parse` through the `output_format` parameter, and the value passed is the Pydantic model class itself:

```python
response = client.messages.parse(
    model="claude-opus-5-6",
    max_tokens=1024,
    output_format=APIResponse,
    messages=[
        {
            "role": "user",
            "content": "Write an API response: request req_2abc3def has an invalid email.",
        }
    ],
)
```

The message names a request ID and a problem, and it mentions no field names. Those come from `APIResponse`, a Pydantic `BaseModel` with four top-level fields:

| Field | Type | Contents |
|---|---|---|
| `status` | `str` | A plain string |
| `data` | `Payload` | A nested object holding `message: str` |
| `errors` | `list[APIError] \| None` | An optional list of error objects |
| `metadata` | `Metadata` | A nested object holding `request_id: str` |

The split tells a developer where to make a change. To describe a different situation, such as another request ID or another problem, edit the user message. To rename a field or add one to the body, edit the Pydantic classes.